**When a plain dictionary isn't what your SDK takes**

This Python entry turns off one built-in tool of Claude Managed Agents (beta) using a plain dictionary:

```python
"configs": [
    {"name": "web_fetch", "enabled": False},
]
```

Not every SDK works with dictionaries or hashes. Where typed values are expected, you construct the same entry from the type specific to `web_fetch`, and every other built-in tool has its own counterpart. These per-tool types are the members of one union, discriminated by `type`, and that union is the element type of the `configs` array (`Configs` and `Type` in C# and Go).